**Q: What event tells me Claude called my own tool in Managed Agents?**

`agent.custom_tool_use`. In Claude Managed Agents, you declare a tool of your own on the agent with `type` set to `"custom"`, and each call that Claude makes to it reaches you as an `agent.custom_tool_use` event.

The Messages API handles the same need differently. There the tool definition travels in the request's `tools` parameter, and you send the tool's results back as `tool_result` blocks. If you work with both products, remember where the declaration lives: on the agent for Managed Agents, in the request for the Messages API.